A live Claude survey reaches users in its audience as a small card shown at a natural break in their work. In Cowork that break falls between tasks, and in chat it comes after a reply. A survey never interrupts a running task. Surveys are short in-product questions created by an organization's admins, and the feature is available in beta for Enterprise plans.